**Troubleshooting: keep-alive requests are running, but the Claude API prompt cache is written again**

*Symptom.* Your client keeps a 5-minute prompt cache warm with keep-alive requests, which are small requests that re-read the cached prefix between turns. The `usage` fields still show the prefix being written again during a long pause.

*Check the schedule first.* The pattern Anthropic tested sends `max_tokens: 0` on a prefix that has not changed, once every 4 minutes. The interval is measured from when the previous request began.

*Check for timeouts.* In Anthropic's Claude Fable 5.2 tests, the client waited 30 seconds for each keep-alive request and never retried. It abandoned 3 of 886, all during 45-minute pauses. On each occasion the cache expired and the following keep-alive request had to write the prefix afresh. The two affected sessions moved the 45-minute keep-alive mean from $0.65 to $0.73 per 5-issue triage session once they were counted. A rewrite is costly relative to a read: Claude Fable 5.2 lists a 5-minute write at $10 per million tokens and a read at $0.20.

*Check for rate-limit refusals.* On Claude Fable 5.1 with 45-minute pauses, three sessions that made one attempt per keep-alive request lost requests when rate limits refused them. Anthropic's reported mean instead uses sessions that tried a refused request again within two seconds.

*Reconsider the setting.* If your pauses are about 45 minutes, the 1-hour cache may suit the job better. It cost $0.59 per 5-issue session on Claude Fable 5.1 against $0.71 for keep-alive, and $0.53 against $0.65 on Claude Fable 5.2. The plain 5-minute cache cost $1.68 and $1.43 respectively.